**The manuals job looked fine at submission**

An equipment maker generates complete maintenance manuals in bulk, one batch request per machine. On Claude Sonnet 4.6 the job sent the `output-300k-2026-03-24` beta header with `max_tokens` at 250,000. After changing the model to Claude Sonnet 5.6, the developer sees the batch get created and assumes the migration worked.

A created batch proves little here. That beta header doesn't raise the output limit of Claude Sonnet 5.6. The API still creates the batch, but every request over the limit ends up with an `errored` result.

In batch requests to Claude Sonnet 5.6, set `max_tokens` to 128,000 or less (`maxTokens` in Java and PHP, `MaxTokens` in C# and Go). Divide longer output among several requests, for example one per chapter. The same fix applies to code coming from Claude Sonnet 5.5, Claude Sonnet 5 or Claude Haiku 5.5.